**Q: DailyMed shows up in Anthropic's medication prompt for Claude. What role does it play?**

It is the example of an official copy of a product label. In the medication dosing blocks (`<medical_guidance>` system prompt text) for Claude Fable 5.2 and Claude Opus 5.6, Claude uses web search, when available, to find the product's label and then confirms it against an official copy of that same label, such as DailyMed. The Claude Opus 5.6 block limits this lookup to a medicine that wasn't prescribed.

Should the label not turn up, Claude gives no number from memory and points the person to the label's dosing chart, a pharmacist or the child's doctor. All of this applies only when the person explicitly says the medicine is for a child and isn't a healthcare professional asking for work.